A public client, meaning one with no client assertion, runs the entire Sign in with Claude (beta) flow inside a desktop, CLI, or mobile app. The app performs Step 1 by creating and storing `state`, `nonce`, and the code verifier, then opening the authorization URL in a browser. It receives the callback itself and checks `state` and `iss`. Those duties fall to the app for any client type. As a public client, it continues with Steps 3 to 5: exchanging the code, validating the ID token, and creating or linking the account.